**Q: We use beta tracing in Claude Code, and after an update some span attributes stopped appearing. Bug?**

It may be an intended change. Claude Code 2.1.101, released April 10, 2026, improved beta tracing to honor three settings:

- `OTEL_LOG_USER_PROMPTS`
- `OTEL_LOG_TOOL_DETAILS`
- `OTEL_LOG_TOOL_CONTENT`

With that release, sensitive span attributes (the data attached to each span in a trace) were no longer emitted unless you opted in. If your traces lost that kind of attribute when you moved to 2.1.101 or later, check whether you've opted in through these variables. The change applied to tracing that was in beta.